**Q: I've been telling my team that more thinking means better output from Claude, always. Someone pushed back after Claude still couldn't tell us what was decided in yesterday's planning meeting. Was I overselling it?**

Yes. Thinking, the work that Claude does before answering, doesn't improve every answer. In particular, it adds no facts that Claude lacks, so reasoning longer can't produce the outcome of a meeting that Claude has no information about. The real gains come when an answer depends on steps, as in math, coding, analysis, and agent work. Lookups and short labels gain little. A more accurate message for your team is that thinking helps Claude work through problems and is not a source of new information.